**Where the project and workspace go on Google Cloud**

Elena does analytics for a grocery chain that uses Claude on Google Cloud (Anthropic managed). She wants the details of one model, has the `gcloud` command-line tool at hand, and is unsure whether her project and workspace belong in headers or in the URL.

On this platform, the Get a Model request of the Models API puts both in the URL path and authenticates with a gcloud access token:

```bash
curl https://claude.googleapis.com/v1/projects/$ANTHROPIC_GOOGLE_CLOUD_PROJECT/locations/global/workspaces/$ANTHROPIC_GOOGLE_CLOUD_WORKSPACE_ID/invoke/v1/models/$MODEL_ID \
    -H 'anthropic-version: 2026-10-21' \
    -H "Authorization: Bearer $(gcloud auth application-default print-access-token)"
```

The host is `claude.googleapis.com`. The path names the project, then `locations/global`, then the workspace, and ends with `invoke/v1/models/$MODEL_ID`, where `$MODEL_ID` is a model identifier or alias. The shell runs `gcloud auth application-default print-access-token` and passes its output as the bearer token in the `Authorization` header.